**asset-comps: approach to parallel research**

In its Research phase, the asset-comps skill from Anthropic's anthropics/life-sciences repository tells Claude to use a subagent tool for parallel research if one is available, spawning several subagents at once where the tooling allows. Doing the research itself is the fallback for when no such tool exists, and in that case Claude writes the same files the subagents would have written. The work may be organized by category, by threat level, by data source, or however suits the landscape.